**The risk detection emails from our self-hosted Claude Managed Agents server arrive fine, which is great, but there's nothing to click in them. Did I miss a mail option?**

You missed a setting, though it sits outside the `mail` block. `console.url` (`CMA_CONSOLE__URL`) is the address where people open the console on your server. Alerts link to that address, and because it has no default, they carry no link until you set it.

```yaml
console:
  url: https://cma.example.com
```

On Docker Compose and Kubernetes, this goes in the settings file. If a `console` section already exists there, add `url` to it, since a second `console` section stops the server from starting. Restart the server to apply the change.